`precondition` is an optional body parameter, of type `BetaManagedAgentsPrecondition`, on the beta Update a Memory endpoint in the Claude API on Amazon Bedrock. It states a condition that the memory, a text document in a memory store, must meet for the update to apply. If the memory does not meet the condition, the request fails with HTTP status 409. A request without `precondition` updates the memory unconditionally.